**Choosing a Guided Workflow in the Taplio Plugin for Claude**

Taplio's plugin lets a user run LinkedIn by talking to Claude, and four guided workflows are built into it. The right one depends on the goal.

**If you have one idea to get into the queue,** choose *Post now*. Taplio describes it as going "From idea to queued draft in one exchange."

**If you want to look back at results,** choose *Performance debrief*, which covers what worked this month and what to do next.

**If you need material for several related posts,** choose *Build a series*. Its inspiration is pulled from what Taplio calls its 5M+ viral posts database.

**If you want to prepare ahead,** choose *Plan your week*, which gives a full week of content, drafted and scheduled.

Requests can also be made in ordinary language. Taplio's own examples include turning a newsletter into a post queued for the next morning, finding three hooks that are working in the user's niche and drafting each one, and asking how posts did this month and what to do next. That last question closely matches the wording of *Performance debrief*.

Claude does this work with a set of 19 tools. Besides those for drafts and media, the plugin provides six more: `get_analytics_overview`, `get_post_analytics`, `get_post`, `list_posts`, `get_me` and `search_inspiration`.